"I gave Claude Code my personal GitHub token yesterday, and I can't tell whether it took," a new hire writes to the help desk. Owen, the support technician, would like an answer without asking her to repeat the steps on a call.

The Claude Compliance API has the record. A `github_token_import` activity (object `GitHubTokenImport`) appears in the feed when a user attempts to import a personal GitHub access token for use with Claude Code. It marks an attempt, so its presence alone doesn't show success.

```
GET /v1/compliance/activities?activity_types[]=github_token_import
```

Owen finds her attempt by `actor` and `created_at`, then reads two required fields. `result` gives the outcome, which is imported, rejected or failed, and `source` is a string that says how the token was imported.